A help desk technician at a research institute gets a ticket: the instructions a physicist found don't match what is on his screen. The technician asks which product he is using, and he reads out the name. That settles nothing, because two products show the same one.

The old, closed Claude Science desktop app and the current Claude Science in Claude are both called **Claude Science** on screen, and each has its own documentation. To tell them apart, the technician asks two questions: how did you get it, and where do you open it? A separately downloaded app, or the `claude-science` command, means the old app, covered by the Claude Science desktop app overview. Something added to Claude and opened in a chat on web, desktop, or mobile is the current one, covered by the Claude Science overview, or by Get started if he hasn't added it yet.